Whether a user wants only background research or a complete trial protocol is settled before any step runs. A startup menu offers three numbered choices, and Claude is instructed to halt until one is selected. Choosing 2, Full Protocol, covers Steps 0 through 5 and sets `execution_mode = "full_protocol"`; choosing 1, Research Only, covers Steps 0 and 1 and sets `execution_mode = "research_only"`; choosing 3 exits. This welcome menu belongs to the clinical-trial-protocol-skill in Anthropic's anthropics/life-sciences repository.